**When is it safe to send the user's next words?**

In an async tool loop on the Claude Messages API, user text can go out only after a response in which no server tool call, MCP connector call, or run of Claude's code is unfinished. Before then, nothing but `tool_result` blocks may appear in the `user` message. To spot a pending server or MCP call, which the API will run on the next request, look for an `id` that no later block in the response repeats as `tool_use_id`. The blocks to inspect are `server_tool_use` and `mcp_tool_use`.